Not knowing whether an Authorization Server supported, expected or required the `offline_access` scope kept major Model Context Protocol (MCP) clients from using it. Cursor, Claude, VS Code and others therefore made no explicit request for refresh tokens by way of that scope, which originated in OpenID Connect. This was one of the problems behind SEP-2207, "OIDC-Flavored Refresh Token Guidance," and it describes the situation when the proposal was created on 2026-02-04. For present requirements, the MCP specification and its changelog apply.